A job-queue worker for a podcast-notes tool records error bodies but never sees response headers. Its developer wants a readable explanation when deleting old turns breaks Claude's earlier reasoning.

On a preserved-thinking model such as Claude Fable 5.2, send the beta header `thinking-binding-controls-2026-08-01` and set `thinking.block_binding.prefix_mismatch_behavior` to `"error"`. A `thinking` block that no longer matches its conversation then produces a 400 from the Messages API, for example:

```text
messages.7.content.0: Invalid `signature` in `thinking` block. The block is bound to a different conversation. Remove the block, or set `thinking.block_binding.prefix_mismatch_behavior` to "drop_block". Content that preceded this block when it was created is missing from this request, starting at `messages.2`.
```

The closing sentence usually names the first changed path. Its wording varies with the kind of edit and it is sometimes absent, so the worker should not require it.